**Q: I've been assuming the agent toolset on a Bedrock agent only covers shell and file tools, nothing for the web. Does the Terraform schema bear that out?**

It doesn't; two web tools are in there. The Anthropic Terraform provider's `anthropic_beta_bedrock_agent` data source reads a Managed Agents agent on Amazon Bedrock, and its `tools.agent_toolset_20260401.configs` list covers eight agent tools: `bash`, `edit`, `glob`, `grep`, `read`, `web_fetch`, `web_search` and `write`. Each name is a read-only nested attribute holding that tool's configuration, for example `tools.agent_toolset_20260401.configs.web_fetch`. So `web_fetch` and `web_search` have their own configuration entries next to the other six. The sibling attribute `default_config` holds the resolved default configuration for agent tools.